**I'm new to building MCP servers. My remote tool needs 12 minutes, and people will use it from the Claude app. How should I design it?**

Split the job into several shorter tool calls, because the Claude app on the web and desktop allows a call to a remote MCP server four minutes in total. The design has three parts:

1. **Stop before four minutes are up.** Return a result even if the work isn't finished.
2. **Tell Claude what's left.** A tool that installs software on 12 tablets could return: "Three of 12 tablets have the new version. Call this tool again to continue."
3. **Skip finished work.** On the next call, pick up where the tool stopped.

Progress updates, which extend the wait in Claude Code, aren't enough against this limit.